**Two parameter names for one job**

An engineer prototyped a real-estate listing extractor with a Claude SDK's `.parse()` method and is now rewriting the call as a raw HTTP request in a shell script. The prototype passes the listing's shape under `output_format`, a teammate's code uses `output_config.format`, and the engineer has to decide which name goes in the request body.

Both relate to JSON outputs, the structured outputs feature that controls the format of Claude's response in the Messages API. They sit at different levels. `output_config.format` is the canonical parameter of the API itself. `output_format` is a convenience that some SDK methods accept, `.parse()` being one example.

The raw request should use `output_config.format`. The same goes for direct calls to `messages.create()`, which take `output_config: {format: {...}}`. The prototype's `.parse()` call can keep its `output_format` argument.